Ingrid's monitoring alerts already reach Claude Code, but she has no way to get Claude's response outside the terminal. Her Claude Code channel, an MCP server pushing events into the session, becomes two-way once it exposes a `reply` tool. In TypeScript, with `@modelcontextprotocol/sdk`, that takes two handlers:

```ts
mcp.setRequestHandler(ListToolsRequestSchema, async () => ({
  tools: [{
    name: 'reply',
    description: 'Send a message back over this channel',
    inputSchema: {
      type: 'object',
      properties: {
        chat_id: { type: 'string', description: 'The conversation to reply in' },
        text: { type: 'string', description: 'The message to send' },
      },
      required: ['chat_id', 'text'],
    },
  }],
}))

mcp.setRequestHandler(CallToolRequestSchema, async req => {
  if (req.params.name === 'reply') {
    const { chat_id, text } = req.params.arguments as { chat_id: string; text: string }
    send(`Reply to ${chat_id}: ${text}`)
    return { content: [{ type: 'text', text: 'sent' }] }
  }
  throw new Error(`unknown tool: ${req.params.name}`)
})
```

Both string parameters are required, `send()` is her outbound function, and any other tool name throws an error. Channels are in research preview; Team and Enterprise organizations must explicitly enable them.